**Q: What triggers demo mode in Anthropic's prior-auth skill, and what does it skip?**

Demo mode in the anthropics/healthcare Prior Authorization Review Skill activates only when two conditions both hold. The NPI must be a recognized demo NPI (`1234567890` or `1234567893`), and the member ID must match the sample data (`1EG4-TE5-MK72` or `1EG4TE5MK72`). If only the NPI matches, it is treated as a real NPI and gets a normal NPPES lookup, which prevents accidental activation in production.

The single thing skipped is the NPPES provider lookup. The skill sets `provider_verified = True` and uses placeholder provider details. All MCP servers must still be connected, and the ICD-10 validation and CMS Coverage search still run.